**Questions a new detection engineer asks about Security posture alerts**

*Where do the alerts come from?*
The Compliance API Activity Feed on Claude Platform records activities about your organization's Security posture. You store those activities in a security information and event management (SIEM) system and run alert rules over them there. Anthropic's sample rules take two things as given: the Compliance API is enabled, and the SIEM is already storing the activities.

*What do the samples detect?*
There are five attestation rules. They catch an accepted risk, a control attested as Failed, an attestation changed by someone outside an allowlist, a burst of changes by one person, and an attestation that ended automatically. All five open with the same filter:

```sql
type == "org_security_control_attestation_updated"
```

*The sample queries have no time range. Which one do I add?*
The range is left out on purpose. Unless a rule says otherwise, cover the time since its last completed run, measured by `stored_at`, the time when you stored the activity. Do not measure it by `created_at`. Activities can arrive late, so a window on `created_at` can pass over one that reaches your SIEM after that window was searched.

*Can I alert when an expected activity never shows up?*
No. An activity missing from your SIEM may simply be late, or the change may be one that the feed does not record. Each rule should fire on an activity that you stored.

*Does anything need to happen before a count?*
Deduplicate by `id` first. This applies to every rule that counts activities.